At an online tutoring company, an engineer called Amara has been asked to build a server that receives live media from lessons held on Zoom. She wonders whether to start from sample code or from an installable package.

The Zoom plugin for Claude includes a quickstart for Zoom Realtime Media Streams (RTMS) that offers both routes. Option 1, the one it recommends, is RTMSManager, which ships inside Zoom's official samples. Amara gets it by cloning the samples:

```bash
git clone https://github.com/zoom/rtms-samples.git
cd rtms-samples/boilerplate/working_js
npm install
```

Option 2 is the `@zoom/rtms` SDK, which she would install from npm together with Express:

```bash
npm install @zoom/rtms express
```

Having no reason to prefer the package, Amara follows the recommendation, clones `rtms-samples` and works from the `boilerplate/working_js` folder.